**Q: `CallToolRequest` and `CallToolRequestParams` sound like the same thing to me. Why does MCP need both?**

They belong to two different layers, a boundary drawn by SEP-1319, the Model Context Protocol (MCP) proposal created on 2025-08-08. `CallToolRequestParams` sits in the data layer, the "what": a transport-agnostic payload definition representing the core information being exchanged. `CallToolRequest` sits in the transport layer, the "how": the protocol-specific wrapper, in this case a JSON-RPC object, that describes how the data is sent. The wrapper refers to the payload:

```ts
export interface CallToolRequest extends Request {
  method: "tools/call";
  params: CallToolRequestParams;
}
```

SEP-1319 is Final and records the design as accepted.